The MCP Financial Services Interest Group (FSIG) keeps discussion at its meetings free-flowing. When a conversation reaches detailed technical work, the group's Facilitators help route that work to Model Context Protocol (MCP) Working Groups. This fits the group's scope, under which FSIG does not substitute for a Working Group's delegated technical decision-making and delivery role.